**A conversation about one more effort cut**

Two engineers were lowering the effort setting on a Claude-powered app to reduce cost, and they had an eval to check quality against.

**Priya:** After the last step down I opened the failing cases. Only two broke, and I think I can patch the prompt for both. Shall I approve the cut?

**Tom:** Run the eval again at the same effort first. Do you get the same two?

**Priya:** No. Those two pass now, and a different pair fails.

**Tom:** That is the expected pattern. Lower effort doesn't break a fixed list of cases. The failures move between runs. The short explanation is "shallower thinking fails wherever the margin is thin", so whichever borderline case happens to tip over is the one you see.

**Priya:** Then reading individual failures tells me nothing about whether the cut is safe.

**Tom:** Per-case reads are never the basis for this decision. You need aggregate non-inferiority over multiple runs. That means pooling several runs and showing that the lower-effort setting is, overall, no worse than what we have now.

**Priya:** Suppose it passes. Should I keep stepping down?

**Tom:** Expect less each time. Savings from effort saturate stepwise: every additional step trims a smaller amount of cost than the step before, while the variance in results increases. You gain less and the measurement gets noisier.

**Priya:** Is that true for our app specifically?

**Tom:** It reflects behavior measured on representative benchmark evals, so treat it as the shape to anticipate. We still re-measure on our own eval before deciding.